**`tool_choice: type "tool" and "any" are not supported for this model.`**

This 400 `invalid_request_error` from the Claude API reports that the requested model has no forced tool use. Either of these settings triggers it:

```text
tool_choice: {"type": "any"}
tool_choice: {"type": "tool", "name": "..."}
```

Such a model still accepts two `tool_choice` values: `auto`, which is the default, and `none`. The check also applies on the token counting endpoint, so counting tokens with a forced setting fails for the same models.